**App Attest setup, start to finish**

*Steps, please. Swift app, Claude for Foundation Models, App Attest.*

You need your Apple Developer Team ID and the admin role in your Claude Console organization. The package is in beta for OS 27.

1. In Xcode, add the **App Attest** capability to the app target under **Signing & Capabilities**.
2. Open `platform.claude.com/keys/app-integrations` and click **Create app integration**.
3. Enter a name and choose the workspace to bill. It can't be changed later, and Anthropic Human Review must not be off there.
4. Enter the Team ID and bundle IDs (up to 32), then click **Create app integration**.
5. Copy the `clid_...` client ID from the **Overview** tab into your code and run on a physical device:

```swift
ClaudeLanguageModel(
  name: .sonnet5,
  auth: .appAttest(clientID: "clid_...")
)
```